Tasting notes at a coffee roastery are a few typed sentences per bean. The subscription site's developer currently glues a note and the customer's question into one long string, and cannot show which sentence an answer rests on.

Citations in the Claude API solve this when the note travels as a document. With the C# SDK, the user message's `List<ContentBlockParam>` starts with a `DocumentBlockParam`: its `Source` is a `PlainTextSource` built from the string, it has a `Title`, and citations are enabled on it. A `TextBlockParam` with the question follows.

```csharp
var response = await client.Messages.Create(new MessageCreateParams
{
    Model = "claude-opus-5-6",
    MaxTokens = 1024,
    Messages =
    [
        new UserMessageParam
        {
            Content = new List<ContentBlockParam>
            {
                new DocumentBlockParam
                {
                    Source = new PlainTextSource("The roast is light. The finish is cocoa."),
                    Title = "House Blend Notes",
                    Citations = new CitationsConfigParam { Enabled = true },
                },
                new TextBlockParam { Text = "How dark is the roast?" },
            },
        },
    ],
});
```

`client` is an `AnthropicClient`.